Lena, a backend developer, added a tool to the Python agent she is building with the Claude Agent SDK in Anthropic's Agent SDK workshop, typing its name into the configuration from memory. Now the agent never finishes: it appears stuck for far longer than a warm-up delay could explain.

A typo in `allowed_tools`, the list of tool names given to the agent, can cause this. When an entry doesn't match the actual tool name, because of a wrong server prefix or a spelling error, the agent may loop trying to call the tool. The sign is in the console, where the failed tool calls repeat.

On seeing those repeats, Lena compares each entry with the real name, character by character. MCP tool names follow `mcp__{server_key}__{tool_name}`, so both the prefix and the tool's spelling need checking.